The postMessage API carries all communication between an MCP App and its host. An MCP App is an interactive HTML interface that a Model Context Protocol (MCP) server returns, and the host is the application that renders it in the chat. The host controls which capabilities the app can access. For example, a host might restrict which tools an app can call, or it might disable the `sendOpenLink` capability.